A missing connector or a failed tool call can get in the way of a team's work with Claude, and admins on Claude Enterprise have a place to see which points of friction like these are most common. The same view lists the deliverables a team produced and the spend for every workstream, meaning each grouping of the team's work. All three appear in a smart report, a feature generally available as of October 28, 2026.